**Comparing consecutive requests to catch hidden rewrites**

In a correct Claude Fable 5.1 agent loop, each Claude API request equals the one before it, apart from the newly appended turns. Recording the exact requests a harness sends during a few ordinary turns and comparing neighbors exposes any rewrite of earlier content. The API offers another route. Under the beta header `thinking-binding-controls-2026-08-01`, set `thinking.block_binding.prefix_mismatch_behavior` to `"drop_block"`, so that invalid thinking blocks are dropped, and during that session log `input_transformations`.